A consultancy on Claude Team is upgrading the whole company to Claude Enterprise. The operations lead, Hannah, has heard that custom skills get lost when accounts move, and she is drafting a warning telling everyone their skills will be gone for good.

That warning mixes up two kinds of move. Custom skills don't transfer when a personal Claude account migrates into an organization, as happens in a domain claim. A whole-organization migration from Team to Enterprise retains members' skills. They reappear once an admin re-enables them.

Hannah rewrites her note. Members already in the Team organization keep their skills, and she adds a task for an admin to re-enable them after the migration. Colleagues who use separate personal accounts on the company domain still need to export their skills before a domain claim moves them.